The Funnel plugin for Claude includes a group of tools for data and fields. Its claude.com marketplace listing names `prepare_data`, `query_data` and `get_dimension_values`, along with the field tools `search_fields`, `mutate_fields` and `apply_field_mutation`. Funnel also lists two further tools, `list_guides` and `search_tools`. All eight are among the 11 Funnel tools whose names lack the `measurement_` prefix.